**Our team wants to follow MCP roadmap planning. When does it start for the releases after March 2027?**

SEP-3398, the Model Context Protocol (MCP) process proposal accepted on 2026-10-14, names two start points. Planning for the September 2027 specification release begins in late January 2027, and planning for the March 2028 release begins in late July 2027. Subsequent cycles follow the full recurring calendar, in which each cycle begins eight calendar months before its target release date and spends its first two months on planning. Releases generally fall on the last Tuesday of March and September, with release managers confirming the exact date in each cycle's published calendar.